`REVIEW.md` can require evidence before Code Review, the pull request review feature in Claude Code, posts a given class of finding. Use this when findings turn out to be wrong. One example instruction is "behavior claims need a `file:line` citation in the source, not an inference from naming." Some `REVIEW.md` instructions need the root file on a protected default branch.